**The tool list of the Ontra MCP Server**

Lin, an IT administrator, keeps an internal wiki page for every add-on her colleagues use with Claude. A coworker has asked for the Ontra one, and she wants to write down exactly which functions it brings, spelled correctly, so that people recognize the names later.

The Ontra plugin's page in the Claude marketplace lists them under "Tools." The Ontra MCP Server, which lets users query their Ontra data from Claude and other AI tools, provides five:

```
atlas_list_accounts
atlas_search
atlas_get
atlas_discover
system_info
```

Four of the names begin with the prefix `atlas_`: `atlas_list_accounts`, `atlas_search`, `atlas_get` and `atlas_discover`. The fifth, `system_info`, is the only one without it. All five are written in lowercase with underscores between words, so Lin copies them into her wiki entry for Ontra in that form.